A valuation associate notices that a three-year summary of a target company shows a growth rate even for the oldest year displayed, and asks how that number could be calculated. Year-over-year (YoY) growth needs a prior year to compare against, and the IB/M&A reference in S&P Global's tear-sheet skill (GitHub repository anthropics/financial-services) plans for it. It tells Claude to pull 4 fiscal years of financials while displaying only 3, using the earliest year solely for the YoY growth computation. That fourth year does not get a column of its own. Segment revenue follows similar logic on a shorter span: Claude pulls revenue by segment for the last 2 fiscal years, because two years are needed to compute YoY growth for each business unit.